Because mistakes are possible when Claude translates a spoken conversation, Anthropic tells users to double-check anything important. It also advises telling the other person in the conversation that Claude is doing the translating. Both recommendations appear in the December 17, 2026 Claude changelog entry that introduced live translation, the beta feature that lets a user share one phone with someone who speaks another language.